Session creation keeps failing in a wedding-planning app. Its admin form collects a spending limit in dollars, and the Python backend forwards the text `"25.00"` unchanged to Claude Managed Agents (beta).

The format is the problem. In a session budget, the hard spend ceiling set when a session is created, `max_list_cost.amount` is a whole number of US cents written as a string. It has no leading zeros and must be greater than zero. Decimal forms such as `"25.00"` are rejected. So `"50"` is 50 cents, `"125"` is $1.25, and `"500"` is $5. A $25 limit becomes:

```python
budget={
    "type": "limit",
    "max_list_cost": {"amount": "2500", "currency": "USD"},
}
```

Stripping the decimals and sending `"25"` would be a different mistake, since that caps the session at 25 cents. The value is a string rather than a number so that no float rounding is ever applied to it.